**If a reply gets truncated, none of its browser actions run. That's still true if I enable the faster streaming mode?**

It isn't. By default, the tool runner in the Python and TypeScript SDKs runs a turn's calls once Claude's response has ended. Passing `stream=True` and `run_tools_eagerly=True` (TypeScript: `stream: true` and `runToolsEagerly: true`) turns on early start, which lets a call to the beta browser or computer toolset begin while the response is still streaming. A call that has started can't be taken back. If the response is then cut off, for instance at `max_tokens`, or your loop exits early, the click or keystroke still happens and Claude never reads its result.